The `--format='value(uniqueId)'` flag narrows the output of `gcloud iam service-accounts describe` to the service account's numeric unique ID:

```bash
gcloud iam service-accounts describe inference-worker@my-project.iam.gserviceaccount.com --format='value(uniqueId)'
```

That number is what a Google identity token carries in `sub`. When setting up Workload Identity Federation for the Claude API, copy it into `match.claims.sub` of the Anthropic federation rule, written as a quoted string such as `"104892101234567890123"`.